**Worked example: auditing an existing agent before adopting message threads**

A team runs a long coding agent on the Claude API and wants a steadier time to first token. They consider message threads, the beta Messages API feature (header `message-threads-2026-08-12`) that holds the conversation server-side so continue requests carry only new messages. They review what the agent does today.

*Organization.* HIPAA readiness and Inference hooks are both off. Either one would rule threads out.

*Compaction on demand.* The agent sets the `compaction` parameter, and its saved history includes a `compaction` block with a `signature`. Each would trigger a 400 when combined with `thread`, so neither can go into a threaded request. The `compact-2026-09-04` header may remain.

*Compaction at a token threshold.* The team's draft uses the `compact_20260112` edit with custom `instructions` and leaves `pause_after_compaction` at its default of `false`. Both choices break the only form that threads accept. They remove `instructions` and set `pause_after_compaction` to `true`. This form is available on their platform, and also on Claude Platform on AWS and Claude in Microsoft Foundry.

*Async tools.* One build tool reports progress through a `tool_result` block with `status: "running"`. A continue request sending that block, or a later block for the same call, can get a 404. The team plans for that error on those turns.

*Data handling.* For their architecture record, they note that threads aren't eligible for zero data retention (ZDR), although their use of other ZDR eligible features is unaffected. Each thread stays in memory under encryption with a server-managed key, is never written to durable storage, and is gone at most 1 hour after it was last used.